Questions about how the CE.SDK engine handles templates, video, export, colors, fills or text are answered in written documentation: concept docs, recipes and explanations in prose. An AI agent using the CoDesign plugin from the Claude marketplace can search this material across the CE.SDK Node.js reference docs, guides and configuration pages. The skill that performs the lookup is named guide.